Sorting third-party access into "can undo" and "cannot undo" columns, a platform engineer at a construction-estimating company reaches the housekeeping access that Anthropic has to the bucket behind their Claude integration.

That access is the maintenance role of the Enterprise Frontier Safeguards (EFS) customer-held Amazon S3 bucket, `anthropic-efs-${RoleDigest}-maintenance` (RoleDigest is the stack's 20-character naming value). Under `slab/`, `media/` and `slab-manifest/`, it reads, writes and soft-deletes objects, with `s3:DeleteObject` as the soft delete. It reads inventory reports under `inventory/`. Each of these grants also holds under `safeguards-data/`. The role can read the bucket's configuration and policy as well, through actions such as `s3:GetLifecycleConfiguration` and `s3:GetBucketPolicy`.

The role never removes an object version, because the CloudFormation template gives it no `s3:DeleteObjectVersion` grant. The engineer should still note that lifecycle rules expire noncurrent versions under `slab/` and `media/` after 3 days.